**Q: I mentioned @Claude in our project channel in Slack and, instead of an answer, got "Claude doesn't respond in channels that include guests." Is something broken?**

Nothing is broken. Claude Tag, the Claude you reach by mentioning `@Claude` in Slack, posts that notice when two conditions hold: the channel includes at least one Slack guest account, and your organization restricts Claude in channels that include guests. That restriction is the default, so you can see the notice even if nobody changed a setting. A single guest is enough to trigger it.

The notice names two ways forward: remove the guests from the channel, or have a claude.ai organization owner allow Claude to work in channels with guests. Moving the conversation to a channel with no guests also works.